**Shared or per-developer sessions, and external IDs**

By default, a Claude apps gateway (Claude Code v2.1.281 or later) that assumes an IAM role for Amazon Bedrock puts all requests in a single session called `claude-apps-gateway`. For a separate session per developer, choose `email` or `sub` as the value of `session_name`. A different need arises when the role's trust policy demands an external ID: the gateway can pass one on each `sts:AssumeRole` call, and a value made only of digits must be in quotes. That value goes in `external_id`, which, like `session_name`, is optional under `assume_role`.

```yaml
      session_name: sub
      external_id: "12345678"
```